**Q: Our platform team is deciding whether to attend Anthropic's November 2026 session on Claude spend in Foundry. In what order was it going to cover things?**

The webinar "Claude in Microsoft Foundry: control the cost, prove the value," scheduled for November 12, 2026, was planned in two stages. It would open with the individual Claude API call and the choices on each call that bring the cost down. After that, it would show how Microsoft Foundry and Claude work together so that spend stays visible, predictable, and under the customer's control. Anthropic framed the session around what leaders ask: who uses Claude, what it costs, and how it pays off.